A port agent needs two things about a tanker her client is expecting: its most recent position, and a record of where it has been. She uses Kpler daily and has added Kpler's connector to Claude, and she wants to know which tools serve vessel tracking.

In the Kpler MCP connector, a read-only Claude marketplace plugin, AIS vessel tracking (ship position data) is handled by two tools:

```
kpler_get_ais_historical
kpler_get_ais_latest
```

As the names indicate, `kpler_get_ais_latest` concerns the latest AIS data and `kpler_get_ais_historical` concerns past AIS data, which matches her two needs. She does not have to write API calls herself; the connector lets her ask Claude about the vessel in plain English.